# How to turn on Claude's thinking from the OpenAI Python SDK

When the OpenAI Python SDK points at the Claude API through Anthropic's OpenAI SDK compatibility layer, the setup for Claude's thinking feature depends on the model.

1. **Check the model.** On Claude 5 and later models and on Claude Mythos Preview, thinking is already on by default. Leave the `thinking` field out.
2. **For any other model, choose a budget.** The value to send is `{"type": "enabled", "budget_tokens": N}`. Pick an `N` of 1,024 or more that stays below `max_tokens` or `max_completion_tokens`, whichever the request sets.
3. **Send it as an extra body field.** The OpenAI SDK defines no `thinking` parameter, so in Python the object goes in `extra_body`.

This example enables thinking on Claude Sonnet 4.6:

```python
import os

from openai import OpenAI

client = OpenAI(
    api_key=os.environ.get("ANTHROPIC_API_KEY"),
    base_url="https://api.anthropic.com/v1/",
)

response = client.chat.completions.create(
    model="claude-sonnet-4-6",
    messages=[{"role": "user", "content": "Who are you?"}],
    extra_body={"thinking": {"type": "enabled", "budget_tokens": 2000}},
)
```

Several behaviors differ from the native Claude API. The response has no thinking content in it, while the native API can return summarized thinking. Sending `{"type": "adaptive"}` as the `thinking` value fails with a 400 error.

Some models reject `enabled` in the native Claude API. For those, the compatibility layer turns `enabled` into adaptive thinking. The request must still contain `budget_tokens`, although the number changes nothing on such a model.

OpenAI's `reasoning_effort` field is no substitute for these settings, because the layer ignores it.